New AI models keep arriving, and an engineering director notices that nobody in his department is responsible for deciding which ones deserve a trial. He looks for how another software company assigned that job. GitLab, which offers a platform for software development, deployment and security, created a model evaluation team. Anthropic's customer story on GitLab says that this team assesses two things: new vendors and new versions of models. Its purpose is to ensure that GitLab uses the best tool for each task. The team belongs to GitLab's multi-model approach, which rests on choosing the right model for each use case. GitLab has a range of tasks to match with models, since its AI features include generative coding, interactive chat, planning summarization, and explaining and remediating software vulnerabilities.